A turn that runs for ninety minutes finishes in a different sandbox from the one where it started, when self-hosted Claude Managed Agents is deployed on Kubernetes or Docker Compose. Your client is sent no event for the handover, and an operator has no setting to postpone it. The cause is the 1-hour limit, under which a sandbox stops after about 1 hour of running, mid-turn or not.